**What `name: okta` does in an issuer entry**

A value such as `name: okta` has two jobs in the `auth.issuers` settings of a self-hosted Claude Managed Agents server. It is the label for that identity provider in log lines. The server also stores it as part of the creator of each resource.

```yaml
auth:
  issuers:
    - name: okta
```

Because of the second job, don't change the value once people have created resources.